**Q: I run the Claude Agent SDK for TypeScript with `CLAUDE_CODE_FORK_SUBAGENT=0`. Some of my subagents start subagents of their own, and these days the parent subagent waits for them. Did I misconfigure something?**

No, that is the default for your setup. Version 0.3.328 of the SDK changed subagents to wait for their own subagents by default when `CLAUDE_CODE_FORK_SUBAGENT=0` is set.

The change concerns nesting: a subagent that starts another subagent waits for it. It was also tied to the environment variable, so the new default applies to runs where `CLAUDE_CODE_FORK_SUBAGENT` is set to `0`, as it is in yours, on SDK 0.3.328 or newer.